**I archived a deployment last week to tidy my list. Where's the unarchive call? In most tools archiving is just hiding.**

Archiving can't be undone here. For Claude Managed Agents scheduled deployments (beta, header `managed-agents-2026-04-01`), archive is terminal: the cron schedule stops and the deployment can no longer be modified. To run that job on a schedule again, create a new deployment.

When you might want a job back later, pause it instead. The Python SDK calls compare like this:

```python
client.beta.deployments.pause(deployment.id)    # reversible with unpause
client.beta.deployments.archive(deployment.id)  # terminal
```

A paused deployment skips its scheduled triggers until you call `client.beta.deployments.unpause(deployment.id)`, and then it picks up at the next scheduled occurrence.